At a small animation-software studio, programmers jot down their Claude Code hours in a shared sheet so that someone can guess each person's spending. Two APIs replace the guesswork.

The first is the Usage and Cost Analytics API, which is in beta. Calling its cost endpoint with these query parameters limits the report to Claude Code and breaks it down per user through the `actor` grouping:

```text
products[]=claude_code&group_by[]=actor
```

The second is the Claude Code Analytics API. It provides per-user estimated costs together with productivity metrics, which suits a studio that wants more than a cost column.

The legacy Usage and Cost API is not the route for this question, because its `/v1/organizations/cost_report` endpoint groups by workspace or description. The studio can choose the beta cost endpoint for a spending breakdown, or the Claude Code Analytics API for estimates plus productivity data.